Priyanka runs the login server for a logistics company's internal tools. It accepts traffic only from approved addresses, and she would rather not add Anthropic's egress ranges to that list.

MCP Tunnels, a private beta that connects Claude to MCP servers in a private network through Cloudflare's Tunnel service, handles this with a split-endpoint OAuth configuration. A gateway route named `auth` carries backend calls (discovery, client registration, token exchange) through the tunnel. The browser-facing `/authorize` endpoint stays on the allowlisted hostname. The last step is pointing the MCP server at the tunnel issuer, so its `/.well-known/oauth-protected-resource` returns:

```json
{
  "resource": "https://mcp.<tunnel-id>.tunnel.anthropic.com",
  "authorization_servers": [
    "https://auth.<tunnel-id>.tunnel.anthropic.com"
  ]
}
```

Both values are tunnel URLs. `resource` uses the `mcp` route and `authorization_servers` uses the `auth` route, which matches the `issuer` in the auth server's own discovery metadata.